**Where the history-editing check is enforced for every account**

The preserved thinking check, or history-editing check, returns a 400 when a request carries a thinking block produced before the system prompt, tool list or an earlier message changed. It is enforced for every account on Claude Fable 5.2, Claude Mythos 5.2, Claude Opus 5.6 and Claude Sonnet 5.6. Claude Mythos 5.1 belongs to the same group on three platforms: the Claude API, Vertex and Foundry. The Message Batches API has a separate default, under which failing blocks don't fail the item unless `prefix_mismatch_behavior: "error"` is set.